**Q: We're a law firm with an app that asks Claude questions about contracts. Each contract goes into the request by its file ID. How do we find out a request's token size before we send it?**

Give the contract to the counting call as base64. Token counting in the Claude API, done with `client.messages.count_tokens()`, can't count a file sent by file ID, and the same is true for a file sent by URL. Build the version of the request that you count with the contract included as base64 data, and use the same model that will answer the question. You don't have to change the real request: once you have the count, it can still send the contract by file ID or by URL.